**Finding out which messages a response answered (TypeScript Agent SDK)**

In a streaming-input session of the TypeScript Claude Agent SDK, messages sent while Claude is responding can share one response, so counting result messages doesn't tell you which user messages each one covers. Identifiers solve this. Give every user message a `uuid` before your prompt generator yields it to `query()`. When Claude finishes a response with a result message, match it to the messages it answers by reading the result's `user_message_uuids` field.